**The `browser_batch` "Permission denied" error after a redirect**

A "Permission denied" error from `browser_batch` following a redirect was resolved in Claude Code 2.1.275. The fix was to stop applying the browser extension's per-site check to classifier-approved calls made in auto mode, which matches how bypass mode treats that check. The extension affected by this change is Claude in Chrome.